**Design note: a Claude tool for litigation prep**

**Purpose.** The tool uses Claude to summarize legal documents and extract their key information for a litigation team. Litigation prep is one of the areas Claude can streamline, alongside contract review and regulatory work.

**Why Claude.** Discovery brings in many documents, and reviewing them by hand is slow and expensive. A need for efficient, affordable review at high volume is a key indicator for using Claude, which works through large document sets rapidly. The same reasoning holds for due diligence and contract analysis.

**Research support.** The tool will also pass case law, statutes and legal commentary to Claude, which can analyze such material in bulk, point out relevant precedents, draw out key legal principles and condense complex legal arguments. The team's lawyers can then spend their effort on higher-level analysis and on developing strategy.

**Citations.** The prompt will ask Claude for accurate citations on all referenced legal points. Credibility and compliance with legal standards depend on proper attribution, and cited summaries are easier for the lawyers to review and verify.

**Evaluation.** Success criteria get settled before the build starts. Summary quality is notoriously hard to evaluate: objective, clear-cut metrics are often missing, unlike in many other natural language processing tasks, and two lawyers may value different things in the same summary. The team will assess output on six suggested criteria, namely factual correctness, legal precision, conciseness, consistency, readability, and bias and fairness.

**Starting point.** The Claude Cookbook's summarization recipe contains an example implementation of legal summarization with Claude, and the developers will read it first.